The `--since` flag of the digest command in Anthropic's Enterprise Search plugin sets a custom time range for the activity summary. It accepts a relative day or a calendar date, as in these examples from the skill's instructions:

```
--since yesterday
--since Monday
--since 2025-01-20
```

It is the alternative to the two fixed windows, `--daily` (last 24 hours) and `--weekly` (last 7 days).